A project manager is drafting a schedule for a docs chatbot and a tool that repairs stale pages, and she wants to see how long comparable work took elsewhere. Anthropic's case study of Mintlify, a developer documentation platform, gives both timelines. Mintlify's Claude-based AI assistant went from prototype to production in two weeks. Most of that time went to prompt engineering and to designing the context pipeline, because the Claude API integration itself was straightforward. The documentation maintenance agent took 3-4 weeks instead of the typical 7-8 weeks. According to the case study, that time reflected the complexity of analyzing codebases and handling git operations rather than any friction with Claude. At Mintlify, the effort sat in prompts, context, codebase analysis and git, which she can compare against her own task list.